**Screenshot annotation in the Code composer (Claude Desktop)**

Screenshot annotation was added to the Code composer, the message box in Claude Desktop's Code tab, in v1.24012.0 on 2026-07-21. It let a user mark up an image before the message was sent. The steps were to click a staged image (one already placed in the composer but not yet sent), open the pencil, and draw. The available tools were pen, shapes, text and colors.